**My teammate's `/context` warning in Claude Code suggests `/compact`, but mine only points to `/clear`. Why would they differ?**

Check whether `DISABLE_COMPACT` is set on your side. When it is, Claude Code's `/context` names `/clear` instead of `/compact` in its over-limit warnings.

This applies to both forms of the warning. One is the `Context exceeds ... limit` form, shown when the conversation has grown past the model's context window. The other is the compaction-window form, shown when you pass a boundary such as 200K on 1M-context models. Without `DISABLE_COMPACT`, the second one reads:

```text
Context is 94k tokens past the 200k-token compaction window — run /compact to reduce usage.
```